**Memo to a new platform lead: set up Claude API keys so that spend can be measured**

Before three teams start shipping on the Claude API, decide how their traffic will be told apart. The reason is cost work. Which cost levers pay off depends on the shape of each workload, not on how many levers exist, and the preferred way to learn that shape is to measure it with the Usage and Cost Analytics API when the organization's access allows. The alternative is to estimate it by reading the code that builds requests.

Measurement has a prerequisite. The reports cover the whole organization, and a key used by several projects blends their traffic beyond attribution. A project's spend can be isolated only when the project has its own API key or workspace.

With that separation in place, two tools become useful:

- **Comparing projects.** `GET /v1/organizations/analytics/usage` can be grouped by `api_key_id` or `workspace_id`, in addition to `model`. Its other `group_by[]` dimensions include `service_tier` and `context_window`.
- **Scoping to one project.** Both `/usage` and `GET /v1/organizations/analytics/cost` take `api_key_ids[]` or `workspace_ids[]`:

```
GET /v1/organizations/analytics/usage?group_by[]=model&workspace_ids[]=<search team workspace>&starting_at=<UTC midnight>&ending_at=<UTC midnight>&limit=1000
```

Suppose the search team and the chat team share a key. A review of search spend would then include chat traffic, and effort could be aimed at the organization's blend instead of the audited project. Separate keys or workspaces remove that problem.

One exception applies. A Claude Enterprise organization cannot split these reports by API key, workspace or service tier, so per-key and per-workspace reads don't apply there.